Even a new alert rule is left for a person to apply in the fictional web shop setup: the agent proposes paste-ready Grafana alert-rule YAML, and the default mode, "human installs," keeps the kit fully read-only. Mitigation is likewise a human job. The agent can post in the channel, page, open PRs with proposed diffs, update the weather canvas the team opted into, and write to three log files (`lessons.md`, `paging-log.md`, `eval/shadow-log.md`), but no monitored system's state is altered by it. The example ONCALL.md in Anthropic's oncall-kit calls this the read-only guarantee.